**Choosing between scalability and ease of implementation**

A team that wants the simpler build when integrating with an external system, and can accept wasted system calls, is describing the pull-based approach. A team that needs greater scalability, and is prepared to handle the security implications of a publicly exposed endpoint, is describing the push-based approach built on webhooks. Each carries a cost: inefficiency for pull, a public endpoint for push. The evaluation set of the Claude Cookbook RAG (retrieval augmented generation) guide, published July 2, 2024, presents these as the two main integration approaches.